Deciding when to think, and how much, is up to the model on Claude Haiku 5.5. That default behavior needs no setting to turn on. Code from Claude Haiku 4.5 that configures manual extended thinking through `budget_tokens` fails with an error on the newer model, so the parameter has to go. What takes over from it is adaptive thinking.